Is this payload correctly signed? A Python handler that triggers self-hosted Claude Managed Agents workers (beta) settles that question before acting on a delivery. It passes the decoded raw body and the headers to one SDK call, then either receives the event or catches an exception:

```python
try:
    event = client.beta.webhooks.unwrap(raw.decode(), headers=headers)
except standardwebhooks.WebhookVerificationError:
    return {"error": "signature verification failed"}, 401
```

The check relies on a signing key prefixed `whsec_`, which the handler host exports in the environment variable `ANTHROPIC_WEBHOOK_SIGNING_KEY`.